**What goes in the `{...}` part of the URL when listing RBAC group members? The group's name?**

Put the group's ID there. The Claude API's List RBAC Group Members endpoint has exactly one path parameter, `rbac_group_id`, a string holding the ID of the RBAC Group whose members you want. The path template is:

```
GET /v1/organizations/rbac_groups/{rbac_group_id}/members
```

With a sample ID such as `rbac_group_012rppKaSVsmTo6NqRDXQXNF`, the full path becomes:

```
/v1/organizations/rbac_groups/rbac_group_012rppKaSVsmTo6NqRDXQXNF/members
```

Paging options (`limit` and `page`) go in the query string, not in the path. Keep in mind that only Claude Enterprise organizations can use the RBAC Groups API.